Prompt stuffing is the straightforward alternative to Retrieval Augmented Generation (RAG), the technique of sending Claude only the relevant chunks of a document. With prompt stuffing, a Claude API application extracts all the text from the document and puts it in the prompt together with the user's question:

```
Answer the user's question about the financial document.

<user_question>
{user_question}
</user_question>

<financial_document>
{financial_document}
</financial_document>
```

The `{user_question}` placeholder receives the question and `{financial_document}` receives the full extracted text. Prompt length has a hard limit, so a long document might not fit.